**Why many RAG systems aim for high recall**

Large language models can filter out less relevant material during generation. For that reason, the Claude Cookbook's retrieval augmented generation (RAG) guide observes, high recall (finding most of the correct chunks) is often the priority in RAG systems, ahead of precision (keeping irrelevant chunks out of the results). The guide does not set one balance for everyone, because the best mix varies with the use case. This balancing act is the trade-off between precision and recall.